**Q: Spotted a typo in our app name after submitting our Claude Linked billing app. Do I have to wait for the review to end?**

Fix it now. While the status is **Testing**, **In review**, or **Not approved**, including a live app with a change in review, edit the name or homepage on **Appearance**, or redirect URIs on **Settings**, and click **Save changes**. A logo saves as soon as you upload or remove it.

The Claude Console shows no confirmation dialog, and the status stays as it was. During a review, Anthropic reviews the app as you've edited it, replacing the earlier version. Linked billing is part of Claude Platform OAuth, in beta.